A drone-survey firm lets Claude start map-stitching jobs that take a while, and the chat keeps ending before the stitched map arrives. The Python code is the usual hand-written loop for the Claude Messages API: call Claude, run tools whenever `stop_reason` is `tool_use`, and return otherwise.

The stitching job is an async tool, one whose call can still be running after Claude's response ends. The basic loop has no notion of that. It exits on the first response whose `stop_reason` (the field saying why Claude stopped) is anything but `tool_use`, for example `end_turn`, even with a call unfinished.

Moving to the SDK tool runner, the helper that executes tools automatically, would not fix this, because it lacks async tool support too. The firm needs a loop built specifically for async tools, one that sends each call's result when it is ready.